A finance controller doubts that an AI tool bought for engineers will matter to her department. At League, a healthcare company profiled in Anthropic's Claude Enterprise case study, Claude spread outside engineering without a mandate. League's chief operating officer scheduled Claude to run tasks overnight, and when the results appeared in Slack, the most common reply was a request for access. The finance team went on to automate more than 60 of its processes, built largely by the team itself. A designer who kept spotting UI bugs but had never opened a pull request was told to ask Claude to open one, and League's designers now ship fixes directly. CTO Dan Galperin said: "Everyone is becoming a product developer."